**Q: Should I worry that Claude Sonnet 5.5 wrote a test file and some docs alongside the function I requested? Does it mean it misread me?**

Not by itself. Claude Sonnet 5.5 tends to add tests, documentation, and small supporting files that fit a repository's conventions, at every effort level and more so at higher effort. The requested change itself stays close to what you asked, and most teams will welcome the extras.

If you prefer only what was explicitly requested, put this single paragraph in the system prompt:

```text
When the work the user asked for is done and checked, stop and report. Don't add features, tests, files, docs, or refactors that weren't asked for. If you think one would help, mention it at the end instead of doing it.
```

At `xhigh` and `max` effort, it reduces these additions and makes changes smaller overall.